When posting is real-time, a general ledger (GL) control account and its subledger should show the same total. To test this, the GL control balance is taken at period end, the subledger trial balance or detail report is taken for that identical date, and the two totals are compared. Whatever gap remains is then investigated, with posting timing, unreflected manual entries and interface errors as the suggested places to look. This four-step sequence is the GL-to-subledger process in the `reconciliation` skill of Anthropic's finance plugin, found in anthropics/knowledge-work-plugins.